**Setting up a Claude API client in Python**

Python programs reach the Claude API through Anthropic's SDK, which is published as the `anthropic` package. Install it from the command line:

```bash
pip install anthropic
```

Then import the package and build a client, the object through which requests are sent. The simplest construction takes no arguments:

```python
import anthropic

client = anthropic.Anthropic()
```

A client created this way finds its own credentials in the environment. It can use the `ANTHROPIC_API_KEY` variable, the `ANTHROPIC_AUTH_TOKEN` variable, or a profile set up with `ant auth login`. For local development this is the preferred form, and it keeps the key from being hardcoded in your program.

The constructor also has an `api_key` argument. Reserve it for situations in which your code has to inject one specific key:

```python
client = anthropic.Anthropic(api_key="your-api-key")
```

So far every example has used `anthropic.Anthropic`, the synchronous class. Programs written in async style use its counterpart, `anthropic.AsyncAnthropic`:

```python
async_client = anthropic.AsyncAnthropic()
```

To put the steps in order for a new project: run the `pip` command, make a credential available through one of the three environment routes, choose the synchronous or async class to match the rest of your code, and call the constructor with empty parentheses unless a particular key must be supplied.